Finding the agents resource for the Claude Managed Agents beta on Amazon Bedrock depends on the SDK language. PHP (`$client->beta->agents`) and C# (`client.Beta.Agents`) go straight from beta to the resource, whereas Java (`client.beta().bedrock().agents()`) and Go (`client.Beta.Bedrock.Agents`) insert a Bedrock step in between. To see what a request to one of these resources can contain, inspect its parameter type. Agent creation uses `anthropic.BetaBedrockAgentNewParams` in Go, a type otherwise named `BedrockAgentCreateParams`.